**Q: I maintain our team's customized Claude plugin and change it often. If I push it to any GitHub repo, does everyone get it?**

Not with just any repo, and teammates have steps of their own. A Claude plugin is a folder of plain-text instruction files, and you share it through GitHub by pushing that folder to a repo that is set up as a marketplace. Each teammate then adds that marketplace and adds the plugin from it.

For a plugin that changes often, the useful part is that teammates can check for updates after you push. The other sharing routes are sending the packaged `.plugin` file, which teammates install with **Add** › **Upload plugin**, or having an admin add the plugin for the organization.